**Q: Code Mode with a required sandbox in Claude Desktop: is there a switch?**

There is a boolean managed key named `codeModeWithSandboxEnabled`, described as "Allow Code Mode where the sandbox is required." Claude Desktop v19.39161.1 added it on 2026-12-17, and the notes for that release also covered 19.39161.0, which some computers got first. Use that key name for MDM deployment through a plist or the registry. In JSON, for a local file or Bootstrap remote configuration, it belongs under `codeSurface` and keeps the same name:

```json
{
  "codeSurface": {
    "codeModeWithSandboxEnabled": true
  }
}
```